**Setting checkboxes, selects and text fields with the Claude browser toolset**

For a checkbox, use a boolean. For a select, use either an option's value or its text. Those are the value rules for changing form elements through the browser toolset of the Claude Messages API, and the same action handles input and textarea elements too. The action that sets all four kinds of element is `form_input`. Here it chooses a select option by its text, with the element given as a reference:

```json
{
  "target": { "type": "ref", "ref": "ref_7" },
  "value": "Large"
}
```